A new Claude Code plugin can begin with starter files already in place for any of seven component types: `skills`, `agents`, `hooks`, `mcp`, `lsp`, `output-style`, and `channel`. List the ones you want after the `--with` flag of `claude plugin init`.

```bash
claude plugin init my-helper --with agents mcp
```

Once the written files are validated, the output starts with `Created plugin "my-helper" at ~/.claude/skills/my-helper`. It then gives the plugin's load id and a `claude plugin disable` command for switching the plugin off.